**Q: I've used my Claude design Skill for a while, and I keep asking for the same tweaks, mostly bolder colors. I thought a Skill was fixed once created. Do I start over?**

There is no need to start over, because a Skill can be revised. After several uses you will notice patterns, such as consistently wanting bolder color choices, tighter information density or specific typography. Update the skill file itself with that feedback so your evolving standards are embedded in it. You can also add new quality gates, meaning checks the work must meet, and incorporate screenshots of work you love as reference examples. Through these edits the Skill can become more personalized to your taste over time.